"Glue" is the term that the single loop plan in the support-desk example of anthropics/single-agent-loop-kit (as-tool run, 2026-10-09) uses for routers, classifiers, planners and context passing, which go away as subagents fold into the main agent. It lists the `delegate` tool with its agent enum and dispatch, the brief the router writes for each specialist and the summary stitching, `run_subagent` once nothing but diagnostics calls it, per-agent tool ownership (`TOOLS_BY_AGENT` and the `declared` check), and ordering rules that exist only to pass context between agents.